**`model_context_window_exceeded` and `refusal`**

`model_context_window_exceeded` is one of two stop reasons to add when Messages API code moves from Claude Haiku 3.5 or Claude Haiku 3 to Claude Haiku 5.5. The other is `refusal`. A stop reason is the `stop_reason` value on a response, which tells the caller why the response ended. Code that inspects that value should have a path for each:

```text
stop_reason: "model_context_window_exceeded"
stop_reason: "refusal"
```